**Decision guide: which Compliance API update answers a Claude Desktop question**

Changes to an organization's Claude Desktop and computer use settings are reported by the Compliance API at `GET /v1/compliance/activities`. Find the `ClaudeOrganizationSettingsUpdated` activity, go through its `updates` array, and match on each entry's `type`. The `previous_value` gives the state just before the change and the `current_value` the state just after.

**Were all desktop extensions already blocked before this change?**
Read `previous_value` on `claude_desktop_extensions_blocked` (schema name `ClaudeDesktopExtensionsBlocked`). True says the "Block all desktop extensions" option had been chosen. False and null both say it had not.

**Is the extension directory hidden from members?**
Use `claude_desktop_extension_directory_hidden` (`ClaudeDesktopExtensionDirectoryHidden`). True means this setting hides the directory in members' Claude Desktop apps, and false or null means it does not. Two controls can produce this entry. One is the "Show extension directory" switch, and the other is "Block all desktop extensions", since that option hides the directory as well. The entry therefore does not prove that someone used the switch.

**Are members limited to listed folders?**
Use `claude_desktop_workspace_folders_limited` (`ClaudeDesktopWorkspaceFoldersLimited`), which records the choice under "Allow workspace folders". True selects "Allow only the folders on the list". False or null selects "Allow all folders". Check the parent setting before drawing a conclusion, because neither choice applies while "Allow workspace folders" is off. That parent setting is reported as `claude_desktop_workspace_folders_disabled`, where true means off.

This Python snippet finds the entries of one type in a parsed activity:

```python
def find(activity, update_type):
    return [u for u in activity["updates"] if u.get("type") == update_type]

for u in find(activity, "claude_desktop_workspace_folders_limited"):
    limited = u.get("current_value") is True
```

Comparing with `True` treats false and null alike, which matches all three questions above.